**Authorizing Microsoft 365 for Claude when the Entra admin has no Claude account**

A Microsoft Entra Global Administrator doesn't need a Claude account to authorize the Microsoft 365 connector. The work can be done on the Microsoft side by adding two service-level identities, known as service principals, that reach the organization's data and resources through the Microsoft Graph API. They are named M365 MCP Server for Claude and M365 MCP Client for Claude. This path, manual setup in Microsoft Entra ID, is also the one to follow when the app install or permissions setup needs troubleshooting.